# Questions and answers on benchmark analysis in skill-creator

**What sequence does the analyzer follow?**
The analyzer agent of the skill-creator plugin (`agents/analyzer.md` in `anthropics/claude-plugins-official`) works through six steps when it handles a benchmark. It reads the benchmark data, then analyzes patterns per assertion, across evals and in the metrics, and finally generates notes and writes them out.

**What does it take from benchmark.json at the start?**
The first step reads the file with all run results. The analyzer notes the configurations tested, `with_skill` and `without_skill`, and gets to know the `run_summary` aggregates, which have already been calculated.

**How does the analyzer recognize that a skill is helping?**
In the per-assertion step it follows each expectation, a pass-or-fail check on the runs, through both configurations. Where an expectation always passes with the skill but fails without it, the skill clearly adds value at that point.

**Can the comparison show the opposite?**
Yes. An expectation that always fails with the skill yet passes without it is read as a sign that the skill may be hurting.

**What changes in the cross-eval step?**
Attention moves from single expectations to whole evals. The analyzer asks three questions there: whether certain types of eval are consistently harder or easier, whether some evals show high variance while others are stable, and whether any results are surprising and contradict expectations.

**What does a note about variance look like?**
One illustrative note in the file reads: "Eval 3 shows high variance (50% ± 40%) - run 2 had an unusual failure that may be flaky".